**Custom classifiers in Enterprise Frontier Safeguards?**

*We have in-house misuse classifiers. Since our people handle the review under EFS, I figured we could plug ours into the monitoring. Where do I register them?*

There is nowhere to register them: Enterprise Frontier Safeguards (EFS), currently in beta, doesn't let customers add their own classifiers. The checking of your traffic is done by Anthropic's automated safety monitoring, which looks for patterns of misuse across many requests. What EFS places with your organization is the storage and the review. The monitored data is written to a bucket you own, and people on your team review the Safety Cases. Neither of those roles includes adding classifiers to the monitoring step.